The room for improvement in a Claude-powered app's eval score may not sit in the prompt text at all. A round of hill-climbing spent locating that headroom can justify itself, and this holds most in the first rounds. The analyzer subagent, which proposes each change from train-split evidence, may therefore suggest editing a tool description or changing an API parameter in place of another rephrasing. Such a proposal is described as trying a different lever.